Which tools did the lettering helper have when it produced that page? An editor at a comic-book publisher asks this, and the developer is about to start copying agent settings into a database at the start of every job.

Claude Managed Agents (beta) already records the answer. Each agent in a multiagent session runs in its own thread, and for an ordinary thread the `agent` field of the `SessionThread` is a resolved snapshot of that agent's config: `id`, `name`, `model`, `system`, `tools`, `skills`, `mcp_servers` and `version`. Fetch it with the Python SDK:

```python
thread = client.beta.sessions.threads.retrieve(thread_id, session_id=session_id)
```

Not every thread has that shape. An advisor thread, where the agent consults an advisor mid-turn, has only `{"type": "advisor", "model": ...}`, with no `tools` or `name` to show. Agents defined by a workflow or the coordinator use a third, `inline` form without `id` or `version`.